**How is a reg-gap-analysis run supposed to end? Does Claude just decide what we do next?**

Claude lays out options, and the lawyer picks. The reg-gap-analysis skill in the ai-governance-legal plugin of Anthropic's claude-for-legal repository tells Claude to close with a next-steps decision tree, following the `## Outputs` section of the plugin's CLAUDE.md configuration file. There are five default branches: draft the X, escalate, get more facts, watch and wait, and something else. The skill calls them "a starting point, not a lock-in," and Claude is told to customize the options to what the gap analysis just produced. In the skill's words, "The tree is the output; the lawyer picks."